**Q: What does the Claude Tag Terraform resource report as the origin of the reply mode, especially when nobody has saved one?**

The read-only `sources.reply_mode` attribute of `anthropic_beta_claude_tag_slack_workspace`, in the Anthropic Terraform provider, gives the settings level that `reply_mode` comes from. The reply mode is the setting for how Claude takes part in a channel. When the channel stores a mode, the reported level is the channel. When no mode is stored and `include_inherited=true`, which asks for the settings that apply rather than only the stored ones, the reported level is `default`. A workspace does not take a reply mode of its own: a workspace update that sends a value is refused.